**Getting 1M context on the 4.6 models**

API and pay-as-you-go users of Claude Code have full access to a 1 million token context window on both Sonnet 4.6 and Opus 4.6, while access for subscribers varies by plan. In every case, these two models don't run at 1M by default the way Sonnet 5 or Opus 4.7 do. The larger window comes only from selecting the variant whose name ends in `[1m]`.

```text
/model claude-sonnet-4-6[1m]
```